**Claude Code's retry without a rejected beta value**

The retry without a rejected beta value is one of the automatic recoveries Claude Code performs when it works through an LLM gateway. It triggers when the gateway or the upstream service behind it returns a `400` that rejects, by name, an `anthropic-beta` header value that the retry covers. Claude Code sends the request once more with that value removed, then leaves the value off later requests. Most of the values it covers require Claude Code v2.1.314 or later.